**`jwt_svids` in spiffe-helper's `helper.conf`**

`jwt_svids` tells spiffe-helper which audience to request and which file name to write for a JWT-SVID, SPIRE's signed workload token. For the Claude API the audience is always `https://api.anthropic.com`.

```text
agent_address = "/run/spire/sockets/agent.sock"
cert_dir      = "/var/run/secrets/anthropic.com"

jwt_svids = [{
    jwt_audience       = "https://api.anthropic.com"
    jwt_svid_file_name = "token"
}]
```

`agent_address` is the SPIRE Agent socket. The file named `token` is written under `cert_dir`, so the application sets `ANTHROPIC_IDENTITY_TOKEN_FILE=/var/run/secrets/anthropic.com/token`.